When Claude drafts a clinical trial protocol, it works from two kinds of material with different roles. The attached files, meaning the company's own documents and prior clinical data on the drug, supply most of the protocol's content. Similar trials and FDA guidance serve as references alongside those files. Claude may miss relevant FDA documents, so the team should run its own search of the guidance as well.